A warehouse labeling tool spawns eight background workers, each asking Claude to shorten product names. In the first draft every worker builds its own connection object, and the developer is unsure how to supply the key when it comes from a config file on some machines.

The Anthropic Rust SDK (the beta `anthropic` crate for the Claude API) has two constructors for these cases. `Client::from_env()` is the zero-argument form, and `Client::new(key)` accepts an API key passed explicitly, which suits a key that the program has loaded itself.

Whichever one is used, it should be called once. The recommended pattern is a single client, cloned wherever another part of the program needs it:

```rust
use anthropic::Client;

let client = Client::from_env()?;
let for_worker = client.clone();
```

Each of the eight workers receives such a clone at startup in place of constructing a new client.